**Every tool-use request misses the prompt cache**

When a tool-using conversation on the Claude API never gets a prompt cache hit, compare the settings sent on consecutive requests. A setting that changes from one request to the next is the likely culprit, and three are worth checking. Leave the thinking configuration unchanged for as long as the cached conversation lasts, and do the same with the effort level, `output_config.effort`. The third is `tool_choice`: either stop changing it, or position the `cache_control` breakpoint ahead of where the variation occurs.